**Two checks before changing the model ID**

A travel-itinerary service already runs on an earlier Claude model. A developer plans to paste in a new model ID on Friday afternoon and ship it.

Moving existing code to Claude Opus 5.6 (`claude-opus-5-6`), Claude Fable 5.2 (`claude-fable-5-2`), or Claude Mythos 5.2 (`claude-mythos-5-2`) calls for preparation:

1. **Breaking changes.** Check the Claude Platform migration guides for the breaking changes of the specific target model before moving the code.
2. **Data retention.** An organization with a zero data retention (ZDR) arrangement should check the model's data retention requirements before using it.

The first check applies to anyone moving existing code, while the second is conditional on having a ZDR arrangement. The developer picks Claude Opus 5.6, reads its migration guide, and compares the listed breaking changes with the itinerary service's code before switching over.